# Code review: building Anthropic profile files into a container image

**The change.** A pull request copies a developer's whole Anthropic configuration directory into a service's container image, so that the Anthropic SDK finds its Workload Identity Federation settings at startup. Workload Identity Federation swaps an identity provider's JWT for a short-lived Anthropic token.

**Comment 1: the approach is supported.** Shipping federation parameters with an image is one purpose of profiles, the named configuration files that the SDK and the `ant` CLI both read. Changing environments without editing code is the other.

**Comment 2: copy only the config file.** Each profile has two files under the configuration directory, `<config_dir>`, and their sensitivity differs.

| File | Holds | Handling |
| --- | --- | --- |
| `<config_dir>/configs/<profile>.json` | `version`, `authentication`, `organization_id`, `workspace_id`, `base_url` | Non-secret, so it can be committed or built into an image. |
| `<config_dir>/credentials/<profile>.json` | `version`, cached `access_token`, `expires_at`, and `refresh_token` for interactive sign-in | Secret, written by the SDK with mode `0600`. |

The current copy step includes `credentials/`, which puts a cached token into the image. Please restrict it to `configs/`.

**Comment 3: the missing `version` is fine.** Both kinds of file carry a top-level string `version` such as `"1.0"`, in `major.minor` form, and the SDK writes it automatically. This hand-authored config omits it, so the SDK reads the file as the current version.

**Comment 4: the JWT location can come from the environment.** The config has no `authentication.identity_token` block. That is valid, because the SDK falls back to `ANTHROPIC_IDENTITY_TOKEN_FILE` or `ANTHROPIC_IDENTITY_TOKEN`. Please confirm that the deployment sets one of them.